**Grepping for API keys only: is that enough?**

*I searched our sandbox code for every API key to find calls hit by the limited networking restrictions. Did I cover everything?*

Widen the search. The Claude API restrictions on `limited`-networking cloud sandboxes in Claude Managed Agents (beta, header `managed-agents-2026-04-01`) reach beyond API keys. Claude API access tokens and other Claude credentials can also fail on the restricted calls. A script that authenticates with an access token would slip past your search and could still get a 400, 403, or 404 error. Look for the Claude API calls themselves, whichever credential they carry, and move the affected ones out of the sandbox. If one uses another organization's key, do not substitute an access token from the session's organization.